**Inherited a service that calls the Claude API and throws away everything except the text. Where do I start on costs?**

Begin by logging `response.usage` on each call. For an application that doesn't record usage, adding that logging counts as a free win, a change that doesn't lower output quality, and it goes in as a diff of its own.

What you gain is a measurement channel. Every cost lever you try afterwards, whether prompt caching, an effort change or a model swap, can be measured from the logged usage, with no need for the usage and cost reports. That lets you read cost per task for each later change from your own application's records.